**Q: Which JSON output fields work on every Claude Code hook event?**

Five universal fields are accepted by every event: `continue`, `stopReason`, `suppressOutput`, `systemMessage`, and `terminalSequence`. Setting `continue` to `false` ends Claude's turn, and `stopReason` is the message the user sees when that happens. `systemMessage` shows the user a warning, `terminalSequence` asks Claude Code to emit a terminal escape sequence, and `suppressOutput` has no effect.

Being accepted doesn't mean being acted on. Some events discard these fields, and some deliver `systemMessage` somewhere other than the transcript. `Notification` and `StopFailure`, for example, discard `systemMessage` and `continue`. `terminalSequence` still works on such events, but only in an interactive session with the interface open and from a hook that doesn't run in the background.